**Q: Won't setting `max_tokens` to 64,000 blow up what I pay for my Claude coding agent?**

It didn't in Anthropic's tests, when measured per solved task. `max_tokens` is the cap on a response's output in a Claude API request. With it raised to 64,000, cost per solved task did not go up.

Don't expect a saving either, because this is a quality lever. On one coding benchmark the higher cap solved up to 57 points more tasks, while another benchmark showed no gain at all. Latency was neutral. Since the benefit varied that much between benchmarks, compare your current cap with 64,000 on your own tasks, and record both the solve rate and the cost per solved task.